# Joining Versus Starting: Two Flows in the Zoom Plugin's macOS Pattern

The Zoom plugin for Claude, found in Anthropic's knowledge-work-plugins repository, describes two ways for a macOS app built on the Zoom Meeting SDK to enter a meeting. An attendee joins, and a host starts. The flows differ in what the backend supplies and in what the app does afterwards.

| | Join (attendee) | Start (host) |
|---|---|---|
| Supplied by the backend | A short-lived signature | The host's `ZAK` token and a role-aware signature |
| Used to enter the meeting | Meeting number and passcode | The host token |
| Final step | Register required meeting delegates before user interaction | Enable host-only controls after privilege verification |
| Number of listed steps | Four | Three |

For an attendee, the order is to fetch the signature, initialize and authenticate the SDK while verifying the callback result, join with the meeting number and passcode, and register the required meeting delegates (the app's handlers for SDK callbacks) before the user interacts.

A host follows a shorter list. The backend provides the `ZAK`, which is the host token, along with a signature that reflects the role. The start flow executes with that host token. Controls reserved for the host are switched on only once privilege verification has taken place.

What the two flows share is the origin of the signature. In both cases it comes from the backend, which matches the plugin's guardrail: "Keep SDK secret off client."